**Q: My backoff loop has gone through several rounds and the Claude API is still answering with 500s. Is there somewhere I can see what's happening?**

Yes: look at [status.anthropic.com](https://status.anthropic.com). That is the place to check when 500 Internal Server Error responses from the Claude API persist.

The order matters. A 500 (`api_error`) comes from a temporary Anthropic service issue or a bug in API processing, so the first response is to retry with exponential backoff, where each wait is longer than the one before. You have done that part. Since the errors outlasted your retries, they count as persistent, and the status page is the next step.